**Q: Do I have to literally say "write a PIA" for the claude-for-legal privacy plugin to pick the PIA skill?**

No, that is only one of several phrasings. The description of the `pia-generation` skill in the privacy-legal plugin (GitHub repository anthropics/claude-for-legal) says to use it when the user says "write a PIA", "privacy impact assessment for", "do we need a PIA for this" or "privacy review this feature". It is also meant to be used when someone simply describes a new data processing activity. PIA stands for Privacy Impact Assessment. Asking whether an assessment is needed at all is therefore enough, and the skill's workflow includes a step that checks exactly that question.